**Q: Where does the dose and schedule go on a FHIR medication order, and what vocabulary identifies the drug?**

In the sample R4 MedicationRequest from the `fhir-developer` skill of Anthropic's Claude for Healthcare plugin, the drug is coded with RxNorm, whose system is `http://www.nlm.nih.gov/research/umls/rxnorm`. Dosing goes in a `dosageInstruction` array. The sample's entry has three parts: the instruction in `text`, a schedule in `timing.repeat` made of `frequency`, `period` and `periodUnit`, and a `doseAndRate` array holding a `doseQuantity`. These are the relevant elements:

```json
"medicationCodeableConcept": {
  "coding": [{"system": "http://www.nlm.nih.gov/research/umls/rxnorm", "code": "1049502", "display": "Acetaminophen 325 MG"}]
},
"dosageInstruction": [{
  "text": "Take 2 tablets every 6 hours as needed",
  "timing": {"repeat": {"frequency": 4, "period": 1, "periodUnit": "d"}},
  "doseAndRate": [{"doseQuantity": {"value": 2, "unit": "tablet"}}]
}]
```